Finding which cells hold broken formulas after a recalculation means reading a per-error breakdown: each error type gets a `count` and a list of `locations`, as in this entry:

```json
"#REF!": {
  "count": 2,
  "locations": ["Sheet1!B5", "Sheet1!C10"]
}
```

Such entries live under `error_summary`, a field that is present only if errors were found. Beside it are `status` ("success" or "errors_found"), `total_errors` and `total_formulas`. This is the JSON returned by `recalc.py` in the xlsx skill of the excel-demo (anthropics/claude-agent-sdk-demos), which instructs Claude to respond to `errors_found` by reading the summary, correcting the cells and running the recalculation again.